**Q: A/B test between Opus 4.7 and Fable 5, identical payloads with thinking disabled. Only the Fable arm errors. Bug?**

That's expected. Opus 4.8 and Opus 4.7 accept an explicit disable:

```json
{"thinking": {"type": "disabled"}}
```

Fable 5, 5.1 and 5.2 do not, and neither do Mythos 5, 5.1 and 5.2. For those six models the Claude API returns a 400 at any effort, so adjusting `effort` won't rescue the request. Build the Fable payload without the `thinking` param at all; leave the key out entirely. Your Opus 4.7 arm can keep sending the setting as it does now.